**Why a subagent's tool call shows up twice**

Duplicate tool calls in a live view of a Claude Managed Agents team (beta header `managed-agents-2026-04-01`) come from reading two streams that both carry the call. A child agent's tool call appears on that child's thread stream and can also be cross-posted to the session-level stream as an `agent.tool_use` event. The cross-posted copy is identifiable because it carries `session_thread_id`. When a watcher is attached to every child thread, filter the session loop in Python with `ev.type == "agent.tool_use" and not ev.session_thread_id`, leaving child calls to the child's watcher.